Finding identical instructions pasted into several Claude workspaces suggests the content describes how to do something, for example a team's writing standards or code review process. Background on one body of work, like a product launch, codebase, research initiative or client engagement, belongs in a Project, the workspace that gives Claude persistent context. The repeated how-to instructions, Anthropic says in its March 5, 2026 guide "Skills explained," should become a Skill, a folder of instructions, scripts and resources Claude loads when relevant.